`TERMINFO`, in a custom sandbox image for self-hosted Claude Managed Agents, must name the directory containing `d/dumb`, the terminal description read by the worker's `bash`. On Alpine with `bash` installed, the value is `/etc/terminfo`:

```dockerfile
ENV INPUTRC=/etc/inputrc TERMINFO=/etc/terminfo HISTFILE=/dev/null
RUN test -r /etc/terminfo/d/dumb
```

For another base such as Debian or Ubuntu, use `/lib/terminfo` or `/usr/share/terminfo`, depending on which one has the file. Write the same directory in the `RUN test` line, which halts the build when `d/dumb` is absent.